To get paid by brands, an Instagram user can present a media kit page, and one Claude plugin's listing says it builds that page from the user's real numbers. For converting a Reel's views into customers, the listing names three parts: a page, a direct message tied to a commented keyword, and a review of each step. These are claims from the marketplace entry for Saypage.